**Response buffering in an LLM gateway for Claude Code**

Response buffering, where an LLM gateway holds an upstream reply until it is complete before passing it on, makes Claude Code stall. Claude Code reads each streaming inference response event by event as it arrives, so the way the gateway relays the stream directly affects what the user sees. A compatible gateway passes each event along as it comes in from the upstream provider.